In anthropics/anthropic-sdk-ruby, the repository of the Anthropic SDK for Ruby, REVIEW.md treats two kinds of request handling as problems to report at the Important level. The first is a client-side copy of validation that the API does. The second is code that validates, reorders, defaults or drops part of a request the caller built. Reviewers raise both in addition to functional bugs.